Stored files are piling up at a small architecture firm, and its platform lead, Mei, wants to know where they come from. She has been searching application logs from three services by hand.

One query to the Claude Compliance API activity feed covers this. Uploading a file via `POST /v1/files` logs a `platform_file_uploaded` activity, returned by `GET /v1/compliance/activities` as a `PlatformFileUploaded` object.

```
GET /v1/compliance/activities?activity_types[]=platform_file_uploaded
```

Every entry has `file_id`, the tagged ID of the uploaded file. It may also have `session_id`, the tagged session ID, which is for agent-api only. That field is optional and nullable, so Mei's script has to handle three cases: a string, `null`, or no field at all. Where a string is present, she can group uploads by session.